A Claude API response can still be a refusal after you've asked for an automatic retry. You see the first model's refusal if the category is excluded, if it lacks a recommended model, or if silently removing models outside your access left no candidate. You see the second model's refusal if it declined too, because no third model is tried. A requested model without fallback models simply runs by itself. These are the limits of default routing, set with `"fallbacks": "default"` under the server-side fallback beta `server-side-fallback-2026-07-01`.